Two request URLs on Claude Models on Google Cloud (Anthropic managed) reveal whether the requests shared a workspace, because each URL contains the workspace ID. The equivalent evidence on the Claude API is the `anthropic-workspace-id` header on each response. The check matters when comparing consecutive Messages API requests for prompt cache changes, which requires both to run in one organization and one workspace. If they did not, cache diagnostics answers with the `cache_miss_reason` type `previous_message_not_found`.